**Q: Manual reader test in doc-coauthoring: what should the fresh Claude return for each question?**

Three things. In the manual form of Reader Testing, which Anthropic's doc-coauthoring skill (anthropics/skills GitHub repository) uses when sub-agents are unavailable, you paste or share your document in a new conversation and put the generated reader questions to that fresh instance, called Reader Claude. For every question, instruct it to provide the answer itself, whether anything was ambiguous or unclear, and what knowledge or context the document assumes is already known. Those replies are then checked to see if Reader Claude gave correct answers or misinterpreted anything.